Account standing can decide whether a replayed `thinking` block is used. The Claude API can omit a block produced by another account that is no longer in good standing. This applies to requests to Claude Fable and Claude Mythos models, Claude Opus 5, Claude Opus 5.5, Claude Opus 5.6, Claude Sonnet 5.5, Claude Sonnet 5.6 and Claude Haiku 5.5. The request succeeds, and the model replies without that reasoning. Since the cause is the block's origin, fixing history edits does not help.